**Could a workload holding an `org:admin` token create a second admin rule for itself?** *I always figured admin meant it could hand out admin.*

It could not. In Workload Identity Federation, an `org:admin` access token may create or modify only federation rules whose `oauth_scope` is `workspace:developer` or `workspace:inference`. Rules scoped to `org:admin`, `workspace:manage_tunnels`, or `flagged_messages:read` are out of its reach, whether it tries to create them or edit them.

The restriction extends to federation issuers, the records for your identity providers. If an issuer backs a rule with any scope other than those two workspace scopes, the `org:admin` token cannot update that issuer.